**A short tag that looks like a receipt number**

While reviewing transcripts from her furniture-ordering assistant, Ingrid spots a brief tag beside Claude's remarks about a slow stock check. She wonders whether her code could match on it to confirm that a supplier's reply is genuine.

It can't serve that purpose. With async tools on the Claude API, where a custom tool call gets a `"status": "running"` result first and its output later, the API adds text to those results that gives each async call a short reference. Claude alone uses it. The reference isn't the call's `id`, and the application neither sends nor parses it; results are tied to their call by `tool_use_id`.

The tag can surface in Claude's responses or thinking, so shoppers who read those can see it too. It doesn't prove that a result is real. Ingrid keeps treating late results as untrusted tool output.